**My incremental Claude Academy sync returns records I already have. Bug?**

*I filter enrollments with `updated_at_gte` and still get some rows identical to last run. How do I stop creating duplicates?*

That's expected behavior. On the Admin API's Claude Academy enrollments endpoint for Claude Enterprise organizations, the `updated_at_gte` filter lists enrollments by change time, and it can also return enrollments that haven't changed.

Match on `id` to handle this. An enrollment keeps its `id`, such as `acen_01HXYZABCDEFGH`, when it changes, so you can pair each returned record with the one you read earlier and update it rather than insert another row. The field is `ID` in the C# and Go SDKs and `id()` in Java.